A manufacturer already has one company-wide signing authority for its internal websites. The developer replacing the certificate authority (CA) on a Claude Enterprise MCP tunnel for factory scheduling tools considers reusing it to skip a step.

The company CA should stay out of the tunnel's deployment. When you supply a CA and its key, the replacement steps place that key inside the deployment, where it is readable. On Kubernetes, anyone who can read the namespace's Secrets can read the CA key. On Docker Compose, the same goes for anyone who can read `data/`.

The right move is a CA made for this tunnel only, created with OpenSSL 3 in a new, empty directory. An Owner helps add it to the tunnel, and after the certificate check, its `ca.key` moves from that directory to a secrets manager.